An equity analyst covers a company that reports results soon. His portfolio manager will not read twenty pages and has asked for something short that still deals with the last call, the rivals, the valuation and whatever has been in the headlines.

The `earnings-preview-single` skill, part of the S&P Global plugin for Claude, generates a concise 4-5 page equity research earnings preview. It draws on four inputs: the most recent earnings transcript, the competitor landscape, valuation, and recent news. That length and those inputs correspond to the manager's request. One condition matters for how he plans his work: the skill is described as covering a single company, so his request should name the one business whose report is coming up. He gets the skill by adding the plugin from the Claude Marketplace.